Designers and product managers who sit directly inside the software development cycle, with all of them using Claude, are a feature of many of the best teams at one company, by its co-founder's account. The claim covers a lot of those teams rather than every team. It was made by Andy Fang about DoorDash, during his Office Hours interview with Anthropic's Boris Cherny.